An old Secret name in the output below is a reason to stop a connect token replacement on a Helm install of a Claude Enterprise MCP tunnel. The check comes after the install has been pointed at its new Secret, and it passes when the new name is all that prints.

```bash
kubectl -n mcp-tunnel get pods -l app.kubernetes.io/instance=mcp-tunnel,app.kubernetes.io/component=gateway \
  -o jsonpath='{..env[?(@.name=="TUNNEL_TOKEN")].valueFrom.secretKeyRef.name}'
```

The command selects pods labeled `app.kubernetes.io/component=gateway` and reports the Secret that each one references for `TUNNEL_TOKEN`. Swap in your install name if it isn't `mcp-tunnel`.